A litigation support specialist receives a subpoena on a busy afternoon and wonders whether a ready-made letter can simply be filled in and sent.

The legal-response skill in Anthropic's Legal Productivity Plugin (knowledge-work-plugins repository) does have a subpoena / legal process category, reached with `/legal-response subpoena`. It contains four sub-categories: acknowledgment of receipt, objection letter, request for extension and compliance cover letter.

The skill attaches a critical note to this category: "Subpoena responses almost always require individualized counsel review. Templates serve as starting frameworks, not final responses." The specialist can therefore use a template to begin, for example, an acknowledgment of receipt or a request for extension, but should treat the result as a draft for counsel to review against the particular matter. Because subpoenas are regulated responses, the skill also says always to note the applicable deadline and regulatory requirements.